**Q: When I allow a Claude Code cloud session to use one folder on my computer, it's confined to that folder and asks before running things, correct?**

Neither assumption is safe. Commands start in the folder you allowed, but Claude can reach files outside it, so the folder is a starting point and not a boundary.

Whether Claude asks first depends on the session's permission mode and your operating system. In auto mode, it runs commands and edits files without asking. On macOS or Linux, it can also run commands without asking in plan mode. To restrict it, add deny rules to `~/.claude/settings.json` on your computer, and on macOS or Linux turn on the sandbox for shell commands too.